**Okay, I've sorted my business tasks by how well they suit AI, and several look promising. Do I tackle them all, or how do I pick where to begin?**

Pick just one. In the AI Fluency for Small Businesses course on Claude Academy, the prioritizing step has you choose a single task that would save you the most time if automated. It must come from either "AI can handle" (standardized, documented, repeatable work) or "AI can assist" (AI drafts or organizes, and a human reviews before anything is sent). Then write a brief sentence explaining why it's your top priority, weighing three things: the time saved, how frequently the task occurs, and how straightforward the automation would be.